**"Teleport again" and the Cloud list in VS Code**

The "teleport again" link came to Claude Code in VS Code with version 2.1.359 on January 5, 2027. It gets the latest messages of a cloud session that you opened but haven't continued locally. In the same release, the Cloud list in VS Code gained two things: search by branch, and an "Open on claude.ai" button.